**Why Claude Desktop on 3P says it doesn't test a Vertex AI credential kind**

A result saying that the app doesn't test this credential kind is expected when Claude Desktop on 3P connects to Google Cloud's Agent Platform with **Interactive sign-in**, **Workforce Identity** or **Helper script**. Nothing is sent to Google Cloud in those cases, although a failing credential helper has its error named in the result. Only **Cloud vendor profile**, the service-account key option, triggers a real check: a brief request to a **Model list** model, made through the Claude Code runtime inside the app. This is how the **Test connection** button works for the **Vertex AI** provider.